Tomás edits podcasts at a cramped desk, and his headphones currently hang from a bent paper clip. He would like a proper printed hook but doesn't know where in Claude to begin.

Claude 3D Builds, in beta on Pro, Max, and Ultra plans, designs physical objects and has two starting points. In a chat, he names the feature and describes the object: "Use 3D Builds to design a headphone hook that clips onto a 25 mm desk. I'll print it in PLA."

The sidebar is the second route, on the web or in Claude Desktop. He hovers over Your library or Artifacts, clicks "+," and picks "3D Builds," looking under "More" if it isn't listed right away. He then describes the hook. Either way, Cloud code execution and file creation must be on in Settings > Capabilities.